**A configured hook can't vouch for the user in auto mode**

A hook's statement that the user approved an action doesn't count as approval in Claude Code's auto mode when that hook is defined in settings files, plugins, skills or agent frontmatter. The classifier compares any such claim of approval or request with what the user actually wrote in the conversation. This is how it handles `classifierContext`, the `PostToolUse` note field available since v2.1.236: from these hooks it is unverified context provided by the application, never proof of intent.